`mcp-client-2026-11-21` is the beta header for images in MCP (Model Context Protocol) tool results, which the Anthropic TypeScript SDK added in version 1.23.0 on 2026-12-18. It is sent in place of earlier MCP beta headers. With this release, the items of `mcp_tool_result` content in the beta types became either text blocks or image blocks, so any code that assumes text needs to check the type of each item.